**The guest check in channels shared with an unpaired workspace**

Claude Tag's guest check runs first in a Slack Enterprise Grid channel shared with an unpaired workspace (one not paired to any Claude organization) whenever guest access, set with **How should Claude work in channels with guests**, is at its default value of **Restrict**. The check can refuse the reply. One example is a channel where the app hasn't been added to the unpaired workspace.